Claude Code has just been updated on Olumide's workstation, and he has six long tasks running without terminals attached. He wants them on the new version, and stopping each one and retyping its instructions sounds like a lost afternoon.

`claude respawn` is meant for this. It restarts Claude Code background sessions, the ones listed in agent view (research preview), for example so that they pick up an updated Claude Code binary:

```bash
claude respawn <id>
claude respawn --all
```

With a short ID, the command restarts that one session whether it is running or stopped, and a session that has a saved conversation resumes it. With `--all`, it restarts running sessions. Olumide uses `--all` for his six active tasks, then runs `claude respawn <id>` for a seventh session he had stopped earlier.